An IT administrator at a logistics company gets the same question from three people in one week. A contractor with a personal Max subscription, a designer on a partner firm's Team plan and an in-house analyst on the company's Enterprise plan all want to hand coding tasks to Claude from a browser and get a branch back.

What they are asking about is Claude Code cloud sessions, which run Claude Code on cloud infrastructure and push a branch to GitHub. These sessions are available on Pro, Max, Ultra, and Team plans, which covers the contractor and the designer. Enterprise has an extra condition: the user needs a seat that includes Claude Code. The administrator should therefore check the analyst's seat type before sending them to claude.ai/code.